A conference attendee is filling in an expense report months after a trip to San Francisco and needs the date, time and speaker of a short hands-on session they remember only as "the one about diamonds."

The session was "Agent Battle: Mine the most diamonds in 45 minutes," part of Code w/ Claude 2026 San Francisco, Anthropic's developer conference. It was listed as a workshop. It was scheduled for May 7, 2026, in San Francisco, USA, from 3:00 PM to 3:45 PM, a slot that matches the 45 minutes in its title. The listed speaker was Matt Roknich of Anthropic.

For the report, the attendee can enter the full title, the session type (workshop), the city (San Francisco), the date (May 7, 2026), the time (3:00 PM to 3:45 PM) and the speaker's name with his affiliation.